A technical writer is compiling an internal list of the tools her team uses, with a column for who made each one. One entry is a plugin that audits project memory files and records what was learned in a session. She needs to know who wrote it and whether it comes from Anthropic or from a third party.

The entry is the CLAUDE.md Management Plugin, and its author is Isabella He of Anthropic. It sits at `plugins/claude-md-management` in the `claude-plugins-official` GitHub repository. The location supports the attribution: that repository's `/plugins` folder holds internal plugins developed and maintained by Anthropic, while third-party plugins in the repository are kept under `/external_plugins`. The writer can record Isabella He as author and list the plugin's two tools, the `claude-md-improver` skill and the `/revise-claude-md` command.